`0.99` is the default and the single value that Claude Mythos Preview and Claude 4.7 and later models will take for one sampling field sent from an OpenAI SDK; `0.95` or `1` would trigger a 400 error. That field is `top_p`, which Anthropic's OpenAI SDK compatibility layer passes through to Claude. Dropping it from requests to those models is the fix. Pairing it with `temperature` in a single call is a separate cause of the same 400 status.